With its beta on October 23, 2026, the Claude Tag API gave Claude Enterprise organizations these operations over Claude Tag in Slack:

- Read and change settings on Slack channels and Slack workspaces.
- Show which settings apply in a channel and where each one comes from.
- Attach Access bundles.

Claude Platform (Claude Console) organizations did not have access to it.